Claude requests from a lab-equipment manual search tool authenticate fine, so its developer wants to reuse the same identity-provider token for the step where a customer's approval code is redeemed.

Under Linked billing (beta, part of Claude Platform OAuth), a back end presents a JWT in two places, and each checks the audience, the value naming the token's intended recipient:

| Destination | Required audience | File variable |
| --- | --- | --- |
| Federation, for the Claude API | The federation rule's audience, or `https://api.anthropic.com` if the rule leaves it blank | `ANTHROPIC_IDENTITY_TOKEN_FILE` |
| `auth.claude.com`, as the client assertion | Exactly one: the app's **Expected audience** on its **Client authentication** tab | `CLIENT_ASSERTION_FILE` |

When the rule's audience is blank, these two values usually differ, so a single token usually can't satisfy both. The developer asks the identity provider for one JWT per audience and stores each in its own file.